The Motley AI plugin, listed in the Claude marketplace, requires a Motley account. There are two options for the data it works on: users can connect their own database, or they can try Motley with demo data. The plugin gives Claude a semantic layer, a set of shared metric definitions, dimensions and table relationships, for answering questions about business data.